**Avoiding a second tool query in a multi-turn chat**

Two habits stop the API from asking a remote Model Context Protocol (MCP) server for its tools again on a later turn. First, send the previous assistant message back exactly as it arrived. Second, keep the MCP connector beta header that the earlier Messages API request used, whether `mcp-client-2026-09-15` or `mcp-client-2026-11-21`. With both in place, the API relies on the list it recorded, which sits in that assistant message as an `mcp_tool_listing` block.